Whether a change would flip the result of a blind comparison between two skills determines how a suggestion is ranked. Changes that would likely alter the outcome are rated high. Those that raise quality but may not change win/loss are rated medium, and marginal, nice-to-have improvements are rated low. This three-level scale is the priority system of the Post-hoc Analyzer, the agent described in `agents/analyzer.md` of the skill-creator plugin in the anthropics/claude-plugins-official repository.